**Trying out an MCP server from npm or PyPI**

To examine a Model Context Protocol (MCP) server that someone has published, begin with that server's README, since launch commands and arguments vary from one server to the next. Then place the launch command after `npx @modelcontextprotocol/inspector`. The PyPI package `mcp-server-git` is started through `uvx`:

```bash
npx @modelcontextprotocol/inspector uvx mcp-server-git --repository ~/code/mcp/servers.git
```

The npm package `@modelcontextprotocol/server-filesystem` is started through a second `npx`:

```bash
npx -y @modelcontextprotocol/inspector npx @modelcontextprotocol/server-filesystem ~/Desktop
```

In both cases the MCP Inspector receives the server's launch command as its arguments.